# Which account holds the connection to a managed MCP server

**Auto-connect with your identity provider** (`oauth.enterpriseManaged`) is a switch that lets Claude Desktop sign a user in to an administrator-managed MCP server through the identity provider at which the user signs in to the app. It works in Claude Desktop 20.10192.0 or later, for servers set to **Bring your own client**. Two rules limit the automatic sign-in. Claude Desktop keeps it only if the account has the user name or email address of the person signed in to the app, and it doesn't sign the user in to a server that the user disconnected or switched off.

Users who had already signed in to the server with a click are handled differently by version.

In Claude Desktop 20.24353.0 or later, such a user is moved to the account that the identity provider names. That account can differ from the one the user picked. The app tries the move after the user starts it, signs in to it, or opens the list of connectors, and it skips the try while the server is in use. A move that fails leaves the user connected with their own account, and **Reconnect** is offered. The move is also reversible. When the administrator turns the switch off again, the user returns to their own account once the access token expires or the app restarts.

Versions before 20.24353.0 make no such move. The user's own sign-in stays for as long as it lasts. A user who wants the identity provider's sign-in goes to the server's page and clicks **Disconnect**, then **Connect**. Claude Desktop asks the identity provider first and falls back to the browser only if that sign-in doesn't work.